**How to set up cost controls in Claude Enterprise**

Claude Enterprise gives admins three cost controls. In guidance dated August 4, 2026, Anthropic generally suggests working through them in the order below, because it is hard to set a sensible limit before seeing a month of real usage.

**Step 1: Gate access.** Access gating lets an admin determine which groups and custom roles can use products like Claude Code and Claude Cowork, rather than flipping an all-at-once switch. Anthropic's advice is to start with one team, watch the results, and then expand department by department.

**Step 2: Configure model controls.** These work at two levels, and each one answers a different question.

- *Entitlements* determine which models a team can access.
- *Defaults* set which model a new conversation starts on.

One arrangement that Anthropic describes is to entitle the teams doing the hardest work to the most capable models and to default everyone else to Sonnet.

**Step 3: Set hard spend caps.** A hard spend cap places a ceiling on usage. Anthropic advises setting caps once the usage baseline is known. A cap can be set at any of three scopes:

- the full organization;
- individual users;
- a group, in which case each member of the group gets the limit.

Two details affect this last step. A group cap is a limit given to each member. Caps also bind right away, so the ceiling is in force as soon as the admin sets it.